**Hunting around the Claude Console for a way to create a key for Claude Platform on AWS and coming up empty. Where is it hiding?**

It's in the AWS Console. Go to **Claude Platform on AWS → API keys**, click **Generate a key**, and copy the key value. API keys for Claude Platform on AWS are both generated and managed there, not in the Claude Console.

Don't substitute a key from elsewhere. Keys created in the standard Claude Console at platform.claude.com are for first-party Claude API access, and they don't work with the Claude Platform on AWS endpoint. Supply the AWS-generated key through the `ANTHROPIC_AWS_API_KEY` environment variable or when you create the SDK client.